**Schema note: storing Claude Managed Agents session events in your own table**

An application that mirrors a Managed Agents session's history needs to decide which events become rows and which columns may be empty.

*Columns every row can have.* All persisted events share three fields: `id`, `type` and `processed_at`. The third is an ISO 8601 timestamp written when the event finishes processing.

*Make `processed_at` nullable.* An event that your application sends, such as a `user.message`, has `null` in this field while it is queued behind earlier events. Plan to update the row when the value appears. Three sent types skip that stage: `user.define_outcome`, `user.custom_tool_result` and `user.tool_result` are processed on receipt and come back already stamped.

*Keep previews out of the table.* The Server-Sent Events stream at `GET /v1/sessions/{id}/events/stream` can also deliver `event_start` and `event_delta`, the live-preview events. They are stream-only, and the `id` they carry belongs to the event they preview. Inserting one as a row keyed on `id` would collide with the persisted event it refers to. Use that `id` to route the preview to the right place in your interface.

*Backfill from the list endpoint.* To load history, read `GET /v1/sessions/{id}/events`. Two query parameters control it:

| Parameter | Role |
| --- | --- |
| `limit` | Page size, 1000 by default |
| `page` | Which page to fetch |

A session with more events than `limit` needs more than one request. In Python, `client.beta.sessions.events.list()` is the SDK call for this endpoint, and it is preferable to raw HTTP because it handles timeout and retry sanely.